Resumable Messages is available for Claude on Amazon Bedrock's `bedrock-runtime` endpoint as a beta feature. That endpoint has two APIs, `InvokeModel` and `Converse`, and Resumable Messages is used through `InvokeModel`. Anthropic's SDK and the `ant` CLI call the InvokeModel API on this endpoint. InvokeModel reads betas from the `anthropic_beta` array in the request body and not from a header, which matters when sending a beta on `bedrock-runtime`.